**Right after `Messages.New` returns in a tool loop, what comes first?**

*I'm hand-rolling the loop in Go. I have `resp`. I was going to run any tool blocks I see, then save everything afterward.*

Reverse that order. With the Anthropic Go SDK, first store Claude's reply: `resp.ToParam()` converts the `Message` into the `MessageParam` that your history holds. Then compare `StopReason` with `anthropic.StopReasonToolUse` to decide whether the loop ends.

```go
messages = append(messages, resp.ToParam())

if resp.StopReason != anthropic.StopReasonToolUse {
    break
}
```

Run tools only on that stop reason, because any other stop can cut a tool call off. When server-side tools are in the request, test for `anthropic.StopReasonPauseTurn` before this check: it means a server-side tool hit its iteration limit, and re-sending the request continues the turn.